**SCIM and the identity provider in the Claude Enterprise seat migration**

SCIM provisioning makes the identity provider (IdP) the source of truth for user accounts in Claude Enterprise once it is enabled. An organization that uses SCIM should therefore confirm, before migrating from Standard and Premium seats to Claude Enterprise seats, that all of its Claude Enterprise users are listed in the IdP. Claude accounts are associated with user emails, so a user whose email has changed in the IdP could lose Claude access.